An operations director at a logistics firm has been asked to brief her board on whether any large company already lets AI agents work through the night without supervision. She wants a named practitioner she can cite.

One account is Anthropic's customer article "Working at the frontier: How Rakuten builds agents overnight with Claude Fable 5," published on July 20, 2026. It features Yusuke Kaji, General Manager of AI for Business at Rakuten, who describes his job as to "find the seeds of transformative innovation and scale them across the company." Kaji had been testing Claude models since September 2024, and he considered Claude Fable 5 a step change for long-running enterprise agents. In his testing, the model ran on its own far longer than its predecessors, checked its own work, and completed nuanced tasks overnight while he slept. The director should present these points as Kaji's assessment.